Timing and usage tracking in the Claude Managed Agents beta rely on observability markers placed around activity, known as span events. For a model inference call, the opening marker is `span.model_request_start` and the closing marker is `span.model_request_end`. An application that logs tokens per call reads them from the closing marker, where the `model_usage` field reports token counts. The same field appears as `ModelUsage` in the C# and Go SDKs and as `modelUsage` in the Java and PHP SDKs.